**Do I need a chart on my hillclimb results page?**

*I'm new to this. I've been iterating on a Claude API app with an eval hillclimb, changing something each round and rescoring. My custom results page, separate from `report.html`, is all tables so far. Is it incomplete without a graph?*

It is complete without one, because a chart is optional on that page. The variant rows and the per-case table carry the results. Should you decide to draw a chart anyway, there is one constraint on its contents: plot only what was tried in each round, and keep the rounds in the order they happened. Anything that was not actually tried in a round stays off the chart.